Pricing at a custom T-shirt printer depends on quantity, garment and ink colors, so the developer made customers fill in a form before the chat opens. He would rather have the assistant collect those details in conversation.

A sample exchange in the Claude prompt can model that step. In Anthropic's Python insurance chatbot for Claude Opus 5.6, the fifth entry in `EXAMPLES` answers a quote request by asking four questions: the vehicle's make and model, its year, its mileage, and the primary driver's age. The assistant then says it will use the quoting tool once the customer answers. Those questions match the required inputs of the `get_quote` tool, which Claude signals the application to run:

```python
"required": ["make", "model", "year", "mileage", "driver_age"],
```

The printer's sample should likewise ask for each input that its pricing function needs and mention the quoting step that follows.